An invoice processing service sends each scanned bill's text to Claude, gets JSON shaped by a schema, and passes it straight to a parser. The code never inspects why a response ended. The team is moving from Claude Opus 5.5 to Claude Opus 5.6 and wants to know whether that shortcut is safe.

It needs a guard. With structured outputs, where the response follows a supplied schema, a Claude Opus 5.6 response can in rare cases fail to match. Such a response can carry the stop reason `schema_enforcement_failed`, a value that Claude Opus 5.5 doesn't return. The same applies to strict tool use. On Amazon Bedrock, the mismatch surfaces as an error instead of this stop reason.

The service should read `stop_reason` first and handle the failure before it parses any JSON. An application with strict tools needs the same check before it runs a tool call.